`/new-sdk-app`, a command in the agent-sdk-dev plugin for starting Claude Agent SDK applications, makes tooling the fifth and last of its requirement questions. Claude is instructed to let the user know which tools it will use and to confirm that those are the tools the user wants. The example given is a user who may prefer pnpm or bun over npm. Whatever the user chooses, Claude is told to respect that preference when carrying out the setup.